The proxy's log is where proxy errors appear for an MCP tunnel stack in Claude Enterprise, including messages such as `no route for host` and `refused inner TLS handshake`. Helm installs have one more place to look: a new pod writes its startup errors in its `check` container. Once you've edited a setting to fix a proxy error, apply the change.